**Does how long a lead has been sitting in my list matter to the Small Business plugin's lead-triage skill, or is it all about fit?**

Age matters too. In the happy-path example for the lead-triage skill, part of Anthropic's Small Business plugin, a lead's age serves as a signal about timing. The sample lead Sarah Chen is 12 days old, which the example labels the "prime window". The sample lead Priya Nair is 18 days old and is described as "approaching stale", with advice to make one more value-add touch before deprioritizing her. Lead age is a separate figure from last activity: Sarah's last activity was 2 days ago and Priya's was 9 days ago.